Halfway through deploying Claude Opus 5.6 for a trivia-question generator, a developer notices a reminder to check the model's retention rule first. She wonders what it says and whether it applies to her.

On Claude in Microsoft Foundry, Claude Opus 5.6 is one of the Covered Models, a group that requires 30-day data retention. The exception is for customers who qualify to use these models with zero data retention, and the account team is the place to ask about qualifying. Without that qualification, the 30-day requirement applies to her deployment.

A separate case covers Azure subscriptions that have Legacy zero data retention (Legacy ZDR). Using Covered Models from such a subscription is explained in Anthropic's guidance "Legacy zero data retention on Foundry." Claude Opus 5.6 (`claude-opus-5-6`) is hosted on Anthropic only.